Fetching an organization's current members from a terminal takes two values: the organization's UUID and a compliance API key. With those stored in the shell variables `ORG_UUID` and `ANTHROPIC_COMPLIANCE_API_KEY`, this curl command passes the key as a Bearer token:

```bash
curl https://api.anthropic.com/v1/compliance/organizations/$ORG_UUID/users \
    -H 'anthropic-version: 2026-10-21' \
    -H "Authorization: Bearer $ANTHROPIC_COMPLIANCE_API_KEY"
```

The command performs a GET request against the Claude Compliance API's List organization users endpoint.